Code execution is the name Claude Platform gives to its tool for running code inside a sandboxed container, an isolated environment for programs. It serves three kinds of work: analyzing data, generating files, and iterating on a solution, which means improving it across repeated attempts. A developer whose Claude API application has to total a year of sales records by region, write the totals to a file, and rework the calculation after a first try can cover all three steps with this one tool.